**Q: Beyond the sponsor and PI, who does what in a protocol drafted with Anthropic's clinical-trial-protocol skill? Who can break the blind in an emergency?**

The medical monitor, if applicable, holds emergency unblinding authority under the skill's Section 10.5 guidance (anthropics/healthcare repository). That role also covers safety oversight, serious adverse event (SAE) review and causality, and dosing decisions. It evaluates stopping rules if there is no data and safety monitoring board (DSMB).

The biostatistician writes the statistical analysis plan (SAP), reviews and validates sample size, generates the randomization schedule and performs analyses, including any planned interim analyses.

A steering committee, if applicable, consists of the Principal Investigator (PI), sponsor, key opinion leaders (KOLs) and biostatistician. It handles protocol design and amendments, study oversight, and publication and authorship decisions.